**Telling Claude that a page read was cut short**

On a sprawling page, the accessibility tree your application returns can grow very long. The convention in the Claude API's browser use tool, `browser_toolset_20260801`, is for your executor to cut the text at 50,000 characters and to say so within it; the API itself enforces no such limit. That notice lets Claude ask again for less. One way is a shallower tree, set through `depth` (default 15, never below 1). The other is a single element's subtree, chosen through `ref`. Both are optional inputs of the `read_page` member.